**Reference: Tasks and Tools of the Attention Connector for Claude**

The Attention connector, found in the Claude marketplace, is for searching, analyzing and acting on sales and client conversations directly from Claude. Users work with it through natural language, so a request is phrased in ordinary words.

**What a user can ask for**

Five kinds of work are named for the connector:

- Querying call transcripts across the user's team
- Surfacing objections and trends
- Reviewing scorecards
- Analyzing deal health
- Creating shareable snippets

A sales user might, for example, ask Claude which objections come up in the team's call transcripts, and then ask for a snippet that can be shared.

**The tools it provides**

The connector comes with ten named tools. The table groups them by the word that begins each name.

| First word | Tools | Count |
|---|---|---|
| search | `search_calls` | 1 |
| ask | `ask_attention` | 1 |
| create | `create_snippet` | 1 |
| get | `get_call_details`, `get_org_overview`, `get_scorecards`, `get_team`, `get_team_members` | 5 |
| list | `list_teams`, `list_reps` | 2 |

Half of the ten tools start with "get", and `create_snippet` is the only one that starts with "create". Two names mention calls (`search_calls` and `get_call_details`), and three mention teams (`list_teams`, `get_team` and `get_team_members`). Several names echo the task list: scorecards appear in `get_scorecards`, and snippets appear in `create_snippet`.